**Questions and answers: what a user meets in a create-cowork-plugin session**

The create-cowork-plugin skill in Anthropic's knowledge-work-plugins repository directs Claude to build a new Claude Cowork plugin through guided conversation and deliver a ready-to-install `.plugin` file.

**Why do the questions have no `None` or `Other` choice?**
The skill has Claude ask through AskUserQuestion, a tool that always provides a Skip button and a free-text box for custom answers. Since those are already present, Claude is told not to add `None` or `Other` as options.

**Is Claude meant to fill gaps with common practice?**
The skill tells it not to assume that "industry standard" defaults are correct.

**In what order are the files created?**
Implementation has four steps. Claude creates the plugin directory structure, writes the `plugin.json` manifest, builds each component, and finishes with a `README.md` documenting the plugin. The exact component formats are kept in `references/component-schemas.md`.

**What is the delivered file called?**
It carries the plugin name from `plugin.json` with the `.plugin` extension. If the manifest's name is `code-reviewer`, the output is `code-reviewer.plugin`.

**How does the user accept it?**
The `.plugin` file appears in the chat as a rich preview. From there the user can browse the plugin's files and accept it by pressing a button.